**Only on this computer and the Trigger card**

**Only on this computer** is a switch under **Advanced settings** in the **New scheduled task** dialog of Claude Code Desktop. It makes the task a local one that runs on your machine. With the switch on, the **Trigger** card lists four schedules: Hourly, Daily, Weekdays and Weekly. **Manual** and **Custom** are absent from that card. They become reachable after creation through the task's **Edit** form, which has all six schedule options, as does the full-page form that some users see in place of the dialog.